# Design note: tracking Plugin changes with `updated_at`

**Context.** An internal catalog mirrors an organization's Plugins from Anthropic's Plugins API, which serves Claude Enterprise organizations only (Claude Platform organizations and those with HIPAA readiness enabled are excluded). The proposal was to refresh a record whenever the `updated_at` field of its `BetaPlugin` object changes. That field is an RFC 3339 date-time.

**What moves the timestamp.** It moves whenever the served version, meaning the one claude.ai gives to members, changes. Pinning counts as such a change, even when an unpinned Plugin is pinned to the version it is already serving. A new version normally moves it too.

**What the timestamp misses.** Changing a Plugin's installation settings or its shares leaves `updated_at` where it was. A version saved in claude.ai that waits for its content scan is another gap: the timestamp moves when that version becomes the served one, and it does not necessarily move at the moment of storage.

**Fields that fill the version gap.** While the newest version is not the one being served, `served_version_id` and `latest_version_id` hold different values. A version waiting for its content scan is one such case. The boolean `served_version_pinned` adds context: it turns true once the served version has been pinned, whether through the Update Plugin endpoint or in claude.ai. As long as it is false, a newly stored version normally becomes the served version.

**Decision.**

1. Store `updated_at`, `served_version_id`, `latest_version_id` and `served_version_pinned` together for each Plugin.
2. Detect an unserved newer version by comparing the two version IDs instead of relying on the timestamp.
3. Compare `organization_installation_preference` directly, since `updated_at` gives no signal for installation settings.